**Q: I don't have strong opinions about cropping or video quality. Which settings should I pass when I subscribe to a Zoom video canvas on Windows?**

Use `ZoomVideoSDKVideoAspect_PanAndScan` and `ZoomVideoSDKResolution_Auto`. The Windows example in the Zoom plugin's Video SDK skill (anthropics/knowledge-work-plugins) recommends both for rendering with the Canvas API, in which the SDK draws video directly to your window. PanAndScan does a smart crop and is labeled the balanced aspect ratio option. With Auto, the SDK chooses the resolution. The example's own code passes this pair, where `user` is an `IZoomVideoSDKUser*` and `hwnd` is the target window:

```cpp
IZoomVideoSDKCanvas* canvas = user->GetVideoCanvas();
if (canvas) {
    ZoomVideoSDKErrors err = canvas->subscribeWithView(
        hwnd,
        ZoomVideoSDKVideoAspect_PanAndScan,
        ZoomVideoSDKResolution_Auto
    );
}
```